A developer at a curriculum nonprofit is reading Anthropic's anthropics/k12-teacher-skills repository and wants to understand how a Markdown outline for a science lesson plan turns into a structured document.

The science reference of the `k12-lesson-differentiation` skill explains the mapping for the teacher plan, `id: teacher_plan`. The outline defines the content and order of the document's `sections`. Each `##` heading becomes one section, and the text under it becomes that section's blocks. Part of the outline looks like this:

```markdown
## Learning Objective
## Three-Dimensional Map
## Tier Grouping
## [Phase Name — whole class]
## [Phase Name — tiered activity]
```

Three block types have assigned jobs. `from_shared` blocks carry the PE (Performance Expectation), the misconceptions and the exit ticket. `phase_header` blocks mark phases. `labeled` blocks hold the bold fields. Each of the five headings above produces its own section, in that order.